# Writing Notification Text for Workflow Runs: Where Each Word Comes From

A team posts chat notifications about dynamic workflow runs, the multi-piece jobs that an agent starts inside a Claude Managed Agents (beta) session. Since these events have no webhooks, the service reads the primary thread's stream. Each message template depends on a particular field.

**"Started tracking: {name}"**
The value is `name` on `workflow_run.created`. Sometimes the model wrote it and sometimes the server assigned it, so the template shouldn't assume a particular style of title.

**"{description}" as a second line**
Omit the line when the field is `null`, which is its value if the workflow supplied no description.

**"Now in phase: {phase name}"**
The trigger is `workflow_run.phase_started`, but that event has no name in it, only `workflow_run_id` and `workflow_run_phase_id`. The wording comes from the `phases` list saved from `workflow_run.created`, where each declared phase has its own `id`, `name` and `description`. Use the id as the text if the list has no match.

**"Run failed: {message}"**
Two events could trigger this one. A run that finishes with `result.type: "error"` delivers its error on `workflow_run.error` and then again on `workflow_run.status_ended`, so posting on both would notify the channel twice about a single failure. The service posts the failure from `status_ended`, reading `result.error.message`, and keeps the run on its watch list until that event arrives. The message is a short server-written sentence with no content from the run, and it is safe to log. `status_ended` has no top-level `error` field, so the path through `result` is required.